A legal operations manager is deciding which colleagues should get a new privacy drafting tool. Her list includes lawyers, a program manager and the help desk, and she is unsure who would use it for what.

Claude for Legal's `privacy-legal` plugin, published by Anthropic, names four roles. Privacy counsel use it for DPA (data processing agreement) review, PIA (privacy impact assessment) sign-off and regulatory gap analysis. A privacy program manager handles DSARs (data subject access requests), PIA intake and vendor privacy review. Product counsel generate PIAs for launches. Support or CS staff give the first-line DSAR response, with escalation. The help desk therefore belongs on her list, with that escalation path in place, and what any of these roles produces is still a draft for attorney review.